An empty string, not null, is what a Claude Managed Agents session on Amazon Bedrock (beta) returns for an attached memory store that has no description. The label and descriptive text shown for the store reflect session creation time, since that is when the service copies them from the store. They appear as the `name` and `description` fields of the session's `memory_store` resource, typed `BetaManagedAgentsBedrockMemoryStoreResource`.